**HTTP hooks and environment variables in Claude Code**

Claude Code's `hooks` setting is an object keyed by hook event. Under each event sits an array of `{ "matcher", "hooks" }` groups, and each entry in a group's `hooks` list declares one of five types: `"command"`, `"prompt"`, `"agent"`, `"http"`, or `"mcp_tool"`. An entry of type `"http"` is an HTTP hook, which sends a request.

Such a request may need a credential, and an HTTP hook can take one from the environment. A header written as `Authorization: Bearer $HOOK_TOKEN` receives the value of the variable `HOOK_TOKEN`. This interpolation is restricted: it works only for variables named in that hook's own `allowedEnvVars`.

A second restriction is available at the settings level. `httpHookAllowedEnvVars` holds an array of environment variable names:

```json
{
  "httpHookAllowedEnvVars": ["MY_TOKEN", "HOOK_SECRET"]
}
```

For a hook that this key covers, the usable variables are those found in both lists. Suppose the merged list is the one above and a covered hook declares `MY_TOKEN` and `HOOK_TOKEN`. It can interpolate `MY_TOKEN`. It can't interpolate `HOOK_TOKEN`, which the setting omits, nor `HOOK_SECRET`, which the hook never declared. Left unset, as it is by default, the key imposes nothing, and each hook's `allowedEnvVars` applies alone.

Placement determines coverage. Managed settings are where the key goes to cover hooks that an organization deploys, and any settings file can carry it to cover other hooks. When several files set it, Claude Code merges their arrays into one list.